**Saving a customer preference to disk from Python**

To have `claude-opus-5-6` note a preference in `./memory` and get only the finished reply back, let the Python SDK run the memory operations:

```python
import anthropic
from anthropic.tools import BetaLocalFilesystemMemoryTool

client = anthropic.Anthropic()
memory = BetaLocalFilesystemMemoryTool(base_path="./memory")

runner = client.beta.messages.tool_runner(
    model="claude-opus-5-6",
    max_tokens=1024,
    messages=[
        {"role": "user", "content": "Remember that customer Acme Corp prefers email follow-ups."}
    ],
    tools=[memory],
)
final_message = runner.until_done()
```

Here `tools=[memory]` supplies the handler, and `until_done()` yields the last message. The pieces are the beta-namespace tool runner and `BetaLocalFilesystemMemoryTool`, the ready-made local implementation of the Claude API memory tool.